When the cloud region hosting a staffing agency's prompt filter goes down, should Claude keep answering? The agency's developer has decided that it should not, and looks for the control.

In Inference hooks, where a Claude Enterprise organization's AI security server issues allow or deny verdicts, the control is **Mode** under **Failure handling**. It applies while the server is unreachable or verdicts time out. **Block the request** fails closed: inference stops, and a file is refused. **Allow the request** fails open: the request reaches the model uninspected, and a file proceeds.

Files have two exceptions (file checks are in beta). Some failures can refuse a file under either setting, even with file checks off. And if Anthropic can't read whether the organization may use Inference hooks, a file proceeds unchecked under **Block the request**, and the organization's size limit doesn't apply.